**Replacing an archived operator service account, step by step**

*I've unlinked all our customers in the Claude Console after our Linked billing operator was archived. What's left?*

Four steps remain to give your app a new operator, the service account that bills linked customers in the Linked billing beta:

1. Create another service account and its federation rule, which lets your back end call the Claude API as that account. The account must be a member of the app's default workspace.
2. On the **Client authentication** tab, click **Change** under **Operator service account**, select the new account, and click **Change service account**.
3. Make sure your back end authenticates as it, then wait a few minutes.
4. Have each customer link again with their existing user profile. Overwrite the earlier connection ID and OAuth tokens with the new ones.